# Attach error codes, sorted by where the fix lies

Customer-owned storage, part of the Enterprise Frontier Safeguards (EFS) beta, keeps a workspace's Sealed Safety Data in a bucket in your own cloud account. You attach an Amazon S3 bucket through the Admin API with `POST /v1/organizations/workspaces/{workspace_id}`. A refused request carries a code in `error.details.error_code`, and with the codes below nothing changes unless the `message` lists changes that were saved.

**The request body is incomplete**

- `human_review_on_with_external_storage`: Anthropic Human Review is on. Add `inference_data_privacy.human_review` with type `disabled` to the same request.
- `transcripts_storage_required`: The request must also carry `inference_data_privacy.transcripts_storage`, the field for Transcripts and Safety Cases.

**The bucket or its record is wrong**

- `storage_not_attachable`: Either the bucket hasn't been activated, or `external_storage_id` doesn't match any External Storage (Anthropic's record of a bucket) in your organization. Activate the bucket or fix the ID, then resend. When the `message` names some other reason, go to your Anthropic account team.
- `storage_profile_mismatch`: The bucket and the workspace need the same user profile, or neither may have one. Follow the instruction in the `message`.

**The obstacle is at the organization level**

- `approval_required`: Anthropic hasn't approved your organization to turn off Anthropic Human Review.
- `baa_confirmation_required`: Your organization has a Business Associate Agreement (BAA). Turn on EFS in the Claude Console, and select the checkbox about protected health information there.
- `workspace_policy_violation`: A policy of your own organization refuses the request. One example is a policy that requires Anthropic Human Review.

Three of these codes involve Anthropic Human Review, and they're easy to confuse. `human_review_on_with_external_storage` says that the setting is still on, `approval_required` says that Anthropic's approval to turn it off is missing, and `workspace_policy_violation` can mean that your organization's policy requires it.